A company's new general counsel has years of signed subscriptions in a contract system and in DocuSign, but the list that tracks renewal deadlines is empty. Entering each one by hand would take days.

Mode 3 of the renewal-tracker skill, in the commercial-legal plugin of Anthropic's claude-for-legal repository, populates the renewal register from those systems. It applies when MCPs (the connections to those tools) are connected and the register is empty or stale. The skill has Claude:

1. Query the CLM, the team's connected contract system, for all agreements with status "Active" and a renewal date field.
2. Query DocuSign for completed envelopes in the last 24 months with "subscription", "renewal" or "auto-renew" in the metadata.
3. Extract the renewal mechanics of each hit and add them to the register.

DocuSign envelopes completed more than 24 months ago are outside that query.